**Q: We're designing a live panel that shows what Claude is doing during long streamed responses. Before the designers go further, what should I read about showing thinking?**

Start with `https://platform.claude.com/docs/en/build-with-claude/thinking.md`. Thinking in the Claude API has display options, and two details about them matter for your panel: they come with beta headers, and they have their own streaming behavior. The page describes the options, the headers and how they behave when you stream.

It answers two related questions too. It says which models write progress updates, so check that the Claude model you plan to use is among them before the design depends on those updates. It also explains how thinking relates to effort, in case you plan to adjust effort as well.